A game developer at a studio with managed Claude Code settings wants his own plugin to set a build-flavour variable so that shell commands compile the debug version. He asks whether the company's security default will stop him.

It will not, provided two things hold: the studio's managed `env` does not set that variable, and it is not among the names the sec-default mod pins, such as the code-loading and request-routing variables. Such a variable is outside sec-default's reach and is a person's plugin's to write with `$.env.set`. The children the engine starts afterwards, namely Bash, an MCP server, `$.process.run` and a person's own hook, start from the environment as written, so his builds see the value. Hooks the organization defines are the exception: they start from the environment as it stood before his plugin's write.